**Finding usage by a tag such as a cost code**

Usage tagged with cost code `CC4410` can be isolated in two ways on the Claude API's beta Get Token Usage By Dimension endpoint (`GET /v1/organizations/analytics/usage`). To check the tags of the claude.ai Project where the usage ran, send `tags[claude_project][cost_code][]=CC4410`. To check the value that grouping by `tags.claude_apps[cost_code]` would show, send `tags[claude_apps][cost_code][]=CC4410`. Both forms belong to the `tags` query parameter. Request logs can capture these keys and values because they travel in the URL. A parent organization's API key, or an organization unable to use these tags, receives a 400.

```
GET /v1/organizations/analytics/usage?starting_at=2026-04-01T00:00:00Z&tags[claude_apps][cost_code][]=CC4410
```